It is a slow Tuesday at a neighborhood bakery, and the owner, Hana, has an hour free. She has heard that Claude can work with the payroll and payment tools her shop relies on, Gusto and Square, but she does not know where to begin or what to open.

What she needs is Claude for Small Business, which is a plugin that runs in Claude Cowork. That makes Claude Cowork the place to start. Setup has four steps:

1. Install the Claude for Small Business plugin.
2. Run the command below.
3. Connect her tools.
4. Pick a task.

```
/smb-onboard
```

At the third step, Hana can connect Gusto and Square, since both are among the 27 new integrations added to the plugin, along with Shopify, Xero, Stripe, and Zapier.